**Q: Opus 5 training data: how recent?**

May 2026. Claude Opus 5 was trained on data up until that month, which makes May 2026 its knowledge cutoff, the date where its training data ends. Anything later may be unknown to Claude Opus 5, and if you ask it about more recent events, the information it gives may not be accurate. For comparison, Claude Opus 5.5 goes one month further, to June 2026, while Claude Opus 4.8 and Claude Opus 4.7 stop earlier, in January 2026. More detail on each model is on the Models overview page in the Claude Docs.